Before his team links an AI assistant to their company's Microsoft-hosted tables, a database administrator at a school supply distributor wants the exact list of operations it could call, including any that remove data or alter tables.

The Microsoft Dataverse connector on the claude.com marketplace, which connects AI assistants to Dataverse data, lists eleven tools:

```
create_record
describe_table
list_tables
read_query
update_record
create_table
update_table
delete_table
delete_record
search
fetch
```

Going by their names, three concern records: `create_record`, `update_record` and `delete_record`. Five concern tables: `list_tables`, `describe_table`, `create_table`, `update_table` and `delete_table`. The remaining three are `read_query`, `search` and `fetch`. On his question about removal, two of the eleven tools have delete in their names, `delete_record` and `delete_table`, and the listing names deleting data among the connector's actions alongside querying, creating, updating and searching.